Readers of a serialized mystery newsletter watch each chapter draft appear live in a Go editing tool. When Claude refuses mid-chapter, the tool's home-made handler collects the text so far, pastes it into a new prompt, and asks another model to carry on.

The beta client-side fallback middleware in the Claude Go SDK, `betafallback.BetaRefusalFallbackMiddleware()`, covers this for streamed requests. When the refusal allows it, the fallback model continues the partial output, and its events join the same open stream. If the API rejects that continuation form of the request, the middleware sends the retry once without it.

Continuation is not guaranteed, since it depends on the refusal. A second limit applies first: a refusal that comes partway through a stream is retried only when it has a credit token. With no token, every SDK returns that refusal to the caller.